**Q: My runbook fires the activation call the second a customer reports "done." Fine for both clouds?**

Add a delay for Google Cloud Storage. After the customer confirms that they ran the setup for their Enterprise Frontier Safeguards (EFS) bucket, wait 10 minutes for the grants to take effect. Then activate the bucket with the Admin API as you would your organization's own, or click **Test setup** if you're working in the Claude Console. The Amazon S3 steps include no such wait. On the S3 side, you can also read the Amazon S3 setup files if you want to review the file first.